`match.subject_prefix` in an Anthropic federation rule holds the Okta service app's Client ID when federating Okta to the Claude API with Workload Identity Federation. The rule matches on the token's `sub` claim. For a service app using `client_credentials`, Okta sets `sub` to the application's Client ID and `iss` to the authorization server's issuer URL.

```json
"match": {
  "subject_prefix": "0oa1b2c3d4e5f6g7h8i9",
  "audience": "https://api.anthropic.com"
}
```